**Before any user has typed a word, what does Claude know about an Agent Skill that I've equipped?**

It knows the Skill's name and description, which the system prompt includes at startup. For a custom Skill called `pdf-processing`, the entry reads:

```
pdf-processing - Extract text and tables from PDF files, fill forms, merge documents. Use when working with PDF files or when the user mentions PDFs, forms, or document extraction.
```

The first sentence of that description states what the Skill does, and the second states when to use it. Both values come from the `name` and `description` fields in the YAML frontmatter of `SKILL.md`, at a cost of about 100 tokens per Skill. The instructions in the body of `SKILL.md` aren't in context yet.